Below 60% confidence in the extraction of clinical data, a prior authorization reviewer is meant to see a warning. The warning states the confidence score and identifies the areas where confidence is low, and the user then chooses whether to continue, request additional documentation or abort. The rule appears under data quality issues in the error handling instructions that the prior-auth-review-skill, in Anthropic's anthropics/healthcare repository, gives to Claude.